Will changing the model for one session alter the agent that other sessions rely on? In Claude Managed Agents (beta) it won't, provided the change is made as a session override. The agent resource is left as it was, its list of versions doesn't grow, and other sessions pointing at that agent see no difference. The change is confined to the new session. This isolation is a property of the `agent_with_overrides` form of the `agent` parameter used at session creation.